The setup turn of `daily-production-report`, a skill in Anthropic's claude-for-manufacturing plugin, is the only writer of the stored floor layout. The floor layout contract sets two conditions before it writes: the person must have confirmed the matches between machines on the drawing and machines in the data, and the person must have typed a name or role. All other runs have read-only use of the layout.